Hikers point a trail app at a signpost and ask which way leads to the hut. The developer's first attempt pasted the picture's link into the question string sent to Claude Opus 5.6.

In the Messages API, a message's `content` can be a string or an array of blocks, and a request with an image uses the array. The `user` message holds an `image` block and a `text` block. The standard Python and `ant` CLI examples put the image first and the question after it, as this Python request does:

```python
import anthropic

message = anthropic.Anthropic().messages.create(
    model="claude-opus-5-6",
    max_tokens=1024,
    messages=[{
        "role": "user",
        "content": [
            {"type": "image", "source": {
                "type": "url",
                "url": "https://platform.claude.com/docs/images/vision-example.jpg",
            }},
            {"type": "text", "text": "What is in the above image?"},
        ],
    }],
)
```

The app substitutes the signpost photo's address and the hiker's own question.